# When to pause: three waiting points in the `runc` lifecycle of self-hosted Claude Managed Agents

Adopting and later leaving `runc`, the standard container runtime, on Kubernetes involves three moments where something has to finish before the next action. `runc` serves nodes that cannot run the sandboxed runtimes gVisor or Kata, and it leaves agents' commands sharing the node's kernel.

## 1. Before the last command of a first install

Work through the stack install as far as saving `cma-values.yaml`, the sandbox values file, then hold off on the final `helm install`. Resume after the sandbox nodes are reserved, the `runc` RuntimeClass exists and the values file names it:

```bash
helm install cma kubernetes/chart --namespace cma -f cma-values.yaml --wait
```

## 2. Before upgrading an existing Amazon EKS install

A deployment that already exists does the same preparation and applies it with `upgrade` in place of `install`:

```bash
helm upgrade cma kubernetes/chart --namespace cma -f cma-values.yaml --wait
```

On Amazon EKS, that upgrade removes the `gvisor` class. Wait until you are done with the sessions that use it. Both Helm commands are run from the top directory of the archive for your server's release.

## 3. Before archiving, after a move to gVisor or Kata

Sessions that started under `runc` stay under `runc` when the deployment moves to a sandboxed runtime. Archiving is how you end them, and it deletes their `/workspace` volumes. Copy out the files that you need first.